# How to deploy the Renewal Watcher template

These steps deploy Renewal Watcher, the contract-deadline template for Claude Managed Agents in Anthropic's anthropics/claude-for-legal repository.

**1. Connect the place where signed agreements live.** Ironclad, set through `IRONCLAD_MCP_URL`, is the default. For iManage, change `imanage` to the following in both `agent.yaml` and `subagents/repo-reader.yaml`, and set `IMANAGE_MCP_URL`:

```yaml
default_config: { enabled: true }
```

For a Google Drive folder, rely on the `gdrive` connector and the fallback search path of `repo-reader`, the worker that reads contracts. A contract lifecycle management system (CLM) without a public MCP (Model Context Protocol) server, such as Agiloft or Conga, needs a custom connector and an updated MCP server block.

**2. Export the variables and run the script.** The iManage and DocuSign URLs are optional, and those connectors must be enabled in the manifest if signed agreements live there.

```bash
export ANTHROPIC_API_KEY=sk-ant-...
export IRONCLAD_MCP_URL=...
export GDRIVE_MCP_URL=...
# Optional — enable in the manifest if your signed agreements live here
export IMANAGE_MCP_URL=...
export DOCUSIGN_MCP_URL=...
../../scripts/deploy-managed-agent.sh renewal-watcher
```

**3. Fill in the Slack channel before the first scheduled run.** Renewal Watcher never sends Slack messages itself. Its `alert-writer` worker emits a `handoff_request`, and the orchestrator routes that request to a Slack send worker. The channel comes from the **House style → Renewal alerts** field of the playbook configuration. If the field is unset, the handoff will dead-letter.

**4. Choose a steering event.** The file `steering-examples.json` contains three examples of these events, one for each kind of run. The first is used by the default Monday-morning sweep. The second and third cover ad-hoc runs scoped to a counterparty and post-signature deviation checks.